Three requirements must hold before an overnight production report can run with no person present: no questions put to anyone, idempotence (repeating a production day replaces the earlier record), and gaps such as a missing export reported without stopping the run. Together they make up what Anthropic's Claude for Manufacturing plugin calls "safe to run unattended" in its `morning-plant-pulse` skill.